**Q: Is there anything built into Claude Managed Agents for recurring runs, or does my own code have to be awake to launch each one? It's a nightly inventory reconciliation.**

It's built in, and it's called a deployment. Call `deployments.create()` with two things: a `schedule`, which says when the job fires, and `initial_events`, the events that open each run. Each time the schedule fires, the deployment creates a session (one run of the agent) autonomously.

For a scheduled job, the deployment replaces the per-session kickoff entirely. On an unscheduled job you would create the session and then send either `user.define_outcome` or `user.message` to start it. For your nightly reconciliation you skip that step, since the opening events are already defined in `initial_events`.